Before a review, an advisor has written notes about a client who is 67 and thinking of selling a business. He wonders whether that background travels along when Claude asks about the client's alternative investments. Under the rules in `ask-caisey.md`, part of Anthropic's Claude for Financial Advisors plugin, it does not. The file tells Claude that the subject is the only client detail in a question to CAISey, CAIS's assistant. The subject is the household, the person or the account, named as it was handed over. Nothing from the meeting, the CRM or the advisor's notes goes in, and neither do circumstances, ages or reasons. A question written to these rules names the household and lists what is wanted, and it leaves out the age and the business sale.